**Case sorting: four requests and the Claude Managed Agents capability that answers each**

A platform engineer receives requests from other teams and must match each to a part of Claude Managed Agents, Anthropic's beta service for running Claude as an autonomous agent. Try each case before reading its answer.

**Case 1.** Two developers want Claude to fetch web pages and run scripts, and they have no time for infrastructure.
*Answer:* Managed Agents with a cloud sandbox. They skip building an agent loop, sandbox, runtime and tool execution layer, and Claude can securely read files, run commands, browse the web and run code. The environment, which configures where sessions run, is here an Anthropic-managed sandbox that is secure and has preinstalled packages and network access.

**Case 2.** A refactoring job needs dozens of tool calls and may take two hours.
*Answer:* Long-running execution. Tasks that last minutes or hours and involve multiple tool calls are the workload Managed Agents is best for.

**Case 3.** A changelog should be drafted every Friday with nobody starting the run.
*Answer:* Scheduled deployments, which trigger recurring agent runs on a cron schedule.

**Case 4.** A ticket says only "can we self-host this?"
*Answer:* Ask which layer is meant, because two different offerings share the word. A self-hosted sandbox is the other environment option: sessions execute on infrastructure you control, which suits compliance or data-residency requirements. Self-hosted Claude Managed Agents goes further and puts the entire Managed Agents service on your own infrastructure. The engineer sends the ticket back with both descriptions before estimating any work.